`protocol_template` and `template_source` are two fields of `waypoints/intervention_metadata.json` in the clinical-trial-protocol skill, part of Anthropic's anthropics/healthcare repository. The `protocol_template` field stores the path of the protocol template file, which can be `assets/[name].md` or a path the user provided. The `template_source` field records whether the template is `"directory"` or `"user_provided"`, and it serves logging and debugging only. Step 3 of the skill reads both values.